A live progress pane, which is optional and in early access, is one of the features that come with a legacy modernization plugin in the Claude marketplace on claude.com. Security hardening, specialist agents and a one-page report are included too. All four are part of the Code Modernization plugin, which is started with the `/modernize` command.